A logistics team runs its shipment-tracking agent on Amazon Bedrock with Claude Managed Agents. Their client looks for a verdict on each tool request before executing it, but the field is missing from every event.

The missing field is `evaluated_permission`, which tells a client whether it may run a custom tool, meaning a tool that the application executes itself. On Amazon Bedrock and on a self-hosted Claude Managed Agents server, `permission_policy` must be set on at least one of the agent's custom tools. Otherwise the agent's `agent.custom_tool_use` events carry no `evaluated_permission`. Setting the policy on one tool meets the requirement:

```json
{
  "type": "custom",
  "name": "track_shipment",
  "description": "Read the current status of a shipment.",
  "input_schema": {
    "type": "object",
    "properties": { "shipment_id": { "type": "string" } },
    "required": ["shipment_id"]
  },
  "permission_policy": { "type": "auto" }
}
```